**Check nginx and Express limits before relying on Inference hooks verdicts**

Left at defaults, nginx accepts 1 MB through `client_max_body_size` and Express's `express.json()` accepts 100 kB, and either can refuse a long conversation with big attachments. For Inference hooks (Claude Enterprise only), that refusal is a webhook failure, so **Allow the request** failure handling would let the prompt through to the model with no inspection. The bodies are large because nothing is cut from the transcript. They usually stay below roughly 10 MB owing to the model's context window, yet the protocol permits as much as 64 MiB.